The profile kept by the Legal Builder Hub plugin, from Anthropic's claude-for-legal repository, includes three sections tied to community skills. The practice profile lists the practice areas in scope and is used to recommend community skills. The installed starter pack records which plugins and skills were installed via the hub, together with their install source. Watched registries are the GitHub repositories or URLs from which the hub pulls community skills.